To work out which rules bind its product, an organization approved through Anthropic's Cyber Verification Program checks three things: the offering type, the Program Models and the Access Tiers listed in its Offering Approval. Every matching requirement has to be met and kept up, and approval under several offering types brings in all the sections for those types. After an update, the older version keeps applying through any transition period that Section 9(b) of the Anthropic Cyber Defender Partner Addendum provides, except where the notice states otherwise. These scope rules belong to the Anthropic Cyber Defender Program Requirements, version 1.0.